**Q: I moved our Enterprise Frontier Safeguards workspace to a new S3 bucket, and objects are already showing up there. That means the old bucket is safe to tear down, right?**

It doesn't. A bucket move in Enterprise Frontier Safeguards (EFS, in beta) customer-owned storage isn't immediate. New Sealed Safety Data can keep going to the old bucket for a while, even after the new bucket has begun receiving objects. If you remove the old bucket, or Anthropic's access to it, too early, you can lose new data.

Keep both the old bucket and Anthropic's access until everything in it is past the retention period and the bucket is no longer listed under **Storage destinations** on the Data retention page of the Claude Console.